**How to prepare a client for workflow runs and advisor consultations in Claude Managed Agents**

A client receives a session's output as events, primarily through `GET /v1/sessions/{id}/events/stream`. Two options in the agent's `multiagent` setting affect what the client code should expect: dynamic workflows, in which the agent runs many agents as a background workflow run, and the advisor, a model that the session consults mid-turn.

**Step 1: confirm that workflows are enabled.** Look at the agent's config for this setting, including the type string `multiagent_20261001`:

```
multiagent: {type: "multiagent_20261001", workflows: {type: "enabled"}}
```

**Step 2: pick out run events by prefix.** The events that describe a run form a family, written `workflow_run.*`. A prefix test covers the whole family without listing its members. In Python:

```python
def is_workflow_run_event(event_type: str) -> bool:
    return event_type.startswith("workflow_run.")
```

Pass each event's type to this function and send the matches to the part of the application that tracks runs. The dot belongs to the prefix.

**Step 3: allow for both forms of advisor delivery.** If the agent has `advisor: {type: "enabled", model}` in `multiagent`, the session can consult that advisor. What the advisor delivers comes in one of two forms, plaintext or redacted. A log viewer or interface written on the assumption of plaintext covers only one of them, so design for the redacted case too.

**Step 4: account for consultation threads.** The advisor feature has threads of its own, called consultation threads. A client that presents a session's threads should leave room for them.

**Step 5: plan for disconnects.** The SSE stream has no replay, so code that follows a long background run cannot count on a reconnect to resend what it missed.